The `env -u` prefix unsets three shell variables for a single `docker compose` command on a self-hosted Claude Managed Agents install that reaches a model gateway through the default provider:

```bash
env -u ANTHROPIC_BASE_URL -u ANTHROPIC_API_KEY -u ANTHROPIC_AUTH_TOKEN docker compose up -d
```

It is needed because values in your shell override the ones in `.env`, and `.env` is where the gateway's address and credential are set. Use it in front of each `docker compose` command, not only the first.